**Enable Claude Tag in Slack**, on the Slack page of Claude Tag settings (https://claude.ai/admin-settings/claude-tag/channels/slack), sits in the middle of a one-time sequence that turns Claude off in unapproved channels. An organization owner first turns off Claude Tag read-only mode if it is on, then turns off this default, then turns read-only mode on so that people can't enable Claude by hand. Finally, `enabled` is cleared on each workspace and unapproved channel that stores `true`, using the Claude Tag API (beta, Claude Enterprise only). Channels in use lose Claude through these steps, so turn it on in approved channels beforehand.